**Q: To be safe, I was going to put both the Foundry resource name and the Foundry base URL next to our key in Claude Code's managed settings. Any harm in having both?**

Yes, that breaks it. When the computer's managed settings hold a Microsoft Foundry key, meaning `ANTHROPIC_FOUNDRY_API_KEY` or `ANTHROPIC_FOUNDRY_AUTH_TOKEN`, setting `ANTHROPIC_FOUNDRY_RESOURCE` and `ANTHROPIC_FOUNDRY_BASE_URL` together makes Foundry requests fail. Pick one of the two. If Microsoft Foundry is also the provider in your Enterprise Admin Console, the one you pick has to match the **Connection** page: use the resource shown there, or enter the same address in **Azure AI Foundry base URL** and set no custom request headers in either place.